A tax-form walkthrough for freelancers swaps its model from Claude Sonnet 4.6 to Claude Sonnet 5.6 by editing a single string. The developer believes every other setting carried over, since the requests never specified how hard the model should work.

One setting did move. The effort parameter steers how much a model thinks under adaptive thinking, and its default on the Claude API varies by model. Claude Sonnet 4.6 defaults to `high`, while Claude Sonnet 5.6 defaults to `medium`. Requests that leave effort unset went from `high` to `medium` with that one edit.

Elsewhere in the current lineup, Claude Opus 5.6 and Claude Haiku 5.5 default to `medium` too, and Claude Fable 5.2 defaults to `high`. To hold the level constant through a migration, the developer should set effort explicitly, for example to `high` on Claude Sonnet 5.6.